**A wildcard in my Anthropic federation rule can only ever match accounts in my own GCP project, right? The issuer is registered under my organization.**

No, that belief is dangerous. The federation issuer you register for Workload Identity Federation with the Claude API is `https://accounts.google.com`, the issuer of Google-signed identity tokens in general, and `sub` in those tokens is an opaque numeric ID with no stable prefix. A `subject_prefix` with a trailing `*` therefore matches arbitrary service accounts across every Google Cloud project, including projects you don't own. Any of those accounts could obtain a federated Anthropic token through your rule.

Remove `subject_prefix` from any rule that accepts Google tokens. Replace it with the full numeric unique ID in `claims.sub`, and pin `claims.email` and `audience` as well.